The structured outputs `format` carries over to each attempt of server-side fallback, a Claude API beta, unless the `fallbacks` entry clears it. How an entry clears it depends on the header. With `server-side-fallback-2026-07-01`, set `output_config` or `format` to `null` on the entry:

```json
"output_config": {"format": null}
```

With `server-side-fallback-2026-06-01`, any `output_config` on the entry that has no `format` removes it.